A 400 error on a reply to a Safety Case can come from sending `benign` or `undetermined` as a category, neither of which Anthropic's beta Safety Cases API accepts. A team that found nothing wrong sends the determination `no_violation` with no categories, leaving the field out or passing an empty list. A team that confirmed a `violation` names one to four categories, such as `cyber`, or uses `other` when none fits. The field carrying them is `policy_categories`.